**Filtering a Managed Agents trace for `bash` calls**

*How do I pick out shell commands among everything under a turn? And what is everything else in there?*

In an OpenTelemetry trace of a Claude Managed Agents session, a `bash` tool use shows up as a span named `anthropic.tool_use bash`, carrying `gen_ai.tool.name = bash`. Filter on that attribute value.

The turn span, `anthropic.session.turn`, has three kinds of work as children:

- one `anthropic.model_request` span for each model request
- one tool span for each tool that the API runs, such as `bash`
- one span for each outcome evaluation

Tool coverage has exceptions. Some cases produce no tool span, and the tool span entry in the OpenTelemetry span reference lists them, so check there before treating a missing span as a bug.